**`wait_for_idle_status`**

`wait_for_idle_status` is a Python helper from the Claude Cookbook's `utilities.py` for Claude Managed Agents. It polls `sessions.retrieve` until the session record's status field settles. The helper exists because of a race: even after a stream has yielded `session.status_idle`, the server-side status can briefly still read `running`, and an immediate `archive()` call would return a 400. Code that streams a turn and archives the session straight afterwards needs this wait.

```python
from utilities import wait_for_idle_status

wait_for_idle_status(client, session.id)
client.beta.sessions.archive(session.id)
```